Getting results from a session that failed and has not resumed takes a fix followed by a choice. In Claude Managed Agents (beta), once the underlying problem is resolved, you either send a `user.message` or go through the workflow runs (executions of agent-written programs that run many agents) and read each `result` directly. This procedure applies when the session remains idle with the stop reason `retries_exhausted`. The problem to fix is described in the event that preceded that idle, `session.error`.